Zencoder had been building AI agents for years when it adopted the Claude Code SDK, and Anthropic's case study says the SDK complemented the company's existing capabilities rather than replacing them. Founder Andrew Filev said it enabled Zencoder "to rapidly add Claude Code alongside our own agent core." By his account, the team could then concentrate on developer experiences and tool integrations while relying on Claude's inference power for the agentic core.